**First time connecting SPIFFE to Claude. Should I just drop in the SDK and see if it works?**

Check the token first. Before integrating an Anthropic SDK, fetch a JWT-SVID (the signed JWT that carries your workload's SPIFFE identity) directly from SPIRE Agent with `spire-agent api fetch jwt`. Decode its payload and confirm that the claims match what your Workload Identity Federation rule expects.

Once they line up, run a small SDK request against the Claude API. The SDK exchanges the JWT-SVID for an Anthropic access token, and a successful exchange returns an `access_token` that starts with `sk-ant-oat01-`. A failed exchange can come back as an opaque `401` `authentication_error`, whose deny reason is on the Claude Console's authentication history page.